Before paying anyone to edit his episodes, a podcast host wants evidence that the editor is good and affordable. He wants to see how earlier clients rated each candidate, what they wrote, and what the work costs.

Fiverr's MCP, available in the Claude marketplace, supports this kind of checking before a commitment. Its listing says that users can search talents, meaning freelancers, by skill or by project type. Users can then check their ratings, read reviews, and browse their gigs and pricing before they commit to a hire.

The host can search by the skill he needs, audio editing, or by the type of project, a podcast. For each editor who looks promising, he checks the rating, reads the reviews, and compares gigs and prices. The tools of Fiverr's MCP include `find_freelancers`, `list_seller_reviews` and `list_seller_gigs`.